**Why the opener can't clear a fork's pull request alone**

Even a person with write access can't get a passing result on their own when they open a pull request from a fork. Someone else with write access, a second maintainer, has to approve first. This holds when a policy rule covers one of the changed files and observe mode is not in use. The requirement belongs to Claude Approvals, whose **Claude Approvals** check on GitHub waits for an approval from a maintainer other than the opener before it can pass on a fork's pull request.